Searching for an earlier release to lock in turns up nothing useful for the author of a Rust service that writes captions for drone survey photos. Her service uses the Anthropic Rust SDK to call `global.anthropic.claude-opus-4-6-v1` on Amazon Bedrock's `bedrock-runtime` endpoint, and she wants to avoid 400 errors tied to the API version.

The background is that Claude models numbered 4.6 or lower don't support API version `2026-10-21` on Bedrock, and the latest Anthropic SDK sends that version by default. Developers in languages such as Python handle this by installing the last major SDK version before the change. Rust has no such option, because no version of the Rust SDK predates `2026-10-21`.

A header override solves it instead. To call Claude Opus 4.6 or another model numbered 4.6 or lower on Bedrock, she sets the Rust client's `anthropic-version` header to `bedrock-2023-05-31`.